A QA tester for a real-estate app that offers live video home tours is writing a checklist for the moment an agent ends a tour and returns to the listings screen. She needs to know what the app is expected to tidy up at that point. The partner-built Zoom plugin in Anthropic's knowledge-work-plugins repository covers this in its iOS Video SDK lifecycle guide, whose final step calls for cleaning up delegates and session resources on exit. The delegates are the ones the app attached when it initialized the Zoom Video SDK, through which it handled participant and media callbacks during the call. The guide's flowchart ends with the same stage, labeled "Leave and cleanup". Her checklist gains two items for the exit path: confirm the delegates are cleaned up, and confirm the session resources are cleaned up.